Between meetings, a general counsel reads approval requests on his phone. Half of them say only "see clause 12, thoughts?", which forces him to find the agreement before he can answer. The escalation-flagger skill, part of the commercial-legal plugin in Anthropic's claude-for-legal repository, sets a standard for the request it drafts that removes this step: the approver should be able to decide from the message alone, with no "let me pull up the contract."

To meet that standard, the drafted ask carries the material inside it: the exact contract wording, the matching quote from the team's playbook, a plain-English account of the issue and its risk, the options and a recommendation. A lawyer invokes it like this:

```
/commercial-legal:escalation-flagger
The Acme MSA has uncapped liability — who approves and what do I say?
```